**The "Add credits" check in Claude for Government**

**Add credits** is a check on the Readiness page in the Claude for Government organization admin portal. If it is unfinished, the billing account that the organization draws from needs credits. Until that account has them, every message from a user on a self-managed tier is refused. Only Anthropic can add credits, so neither the organization owner nor the tenant administrator can clear this check.